`/schedule` creates a recurring task in Claude Cowork when typed in the prompt, and opening Scheduled in the Cowork sidebar is the other way to set one up. For vendor renewals, this task runs the customized `/vendor-review` skill from the Operations plugin every week and drops a negotiation brief 60 days ahead of renewal:

```
/schedule Every Monday at 9am, check the contracts spreadsheet for any vendor renewing in the next 60 days, run /vendor-review against that vendor's folder, and write the brief to Procurement/<vendor>-renewal-<year>/.
```